**Dumb question, maybe. The error ends with "or enable thinking", so do I need to add some special parameter to my Claude request?**

Nothing special is needed. In Claude API errors about turning thinking off, "enable thinking" means adaptive thinking, and there are two ways to get it. The first is to delete the `thinking` parameter from the request altogether. The second is to ask for it explicitly:

```json
{
  "thinking": {"type": "adaptive"}
}
```

Either form satisfies the message. If your request currently sends `{"type": "disabled"}` or `{"type": "between_tools"}`, that value is what turns thinking off, so replace it with `{"type": "adaptive"}` or remove the parameter.